**Q: Two sandbox headaches on my Mac with Claude Code: commands need to talk to a local dev server, and Node scripts can't reach a host I already allowed. Any fixes?**

Claude Code 2.1.352 addressed both. For the local server, it added the `sandbox.network.allowLocalPorts` setting, which lets sandboxed commands on macOS connect to specific localhost ports. That setting is described for macOS.

For Node, the release improved `fetch` and `https` in both the macOS and the Linux sandbox. When they can't reach an allowed host, Claude is told to retry with this environment variable:

```
NODE_USE_ENV_PROXY=1
```

Sandbox auto-allow now accepts `NODE_USE_ENV_PROXY=1` as well.